To find out whether Claude can really reach Google Cloud from a Slack channel, have it fetch one bucket's metadata. Two things must be in place first: `storage.googleapis.com` under **Allowed hosts**, and `storage.buckets.get` granted to the identity on the bucket. Then open a new thread in a channel covered by the connection and ask `@Claude` to run exactly this command, with a readable bucket in place of `example-reports`:

```bash
curl -sS -o /tmp/resp.txt -w '%{http_code}' https://storage.googleapis.com/storage/v1/b/example-reports
```

Have Claude report the printed HTTP status code and paste `/tmp/resp.txt`. This is the connectivity check that verifies a Google Cloud identity connection in Claude Tag.